**Read/write separation in Anthropic Directory review**

The tool-design reference of the `build-mcp-server` skill, part of the `mcp-server-dev` plugin, states that an MCP server submitted to the Anthropic Directory must put read operations and write operations in separate tools. A single tool that accepts both GET and POST/PUT/PATCH/DELETE is rejected. The reference adds that a description cannot stand in for the split: documenting which uses are safe and which are unsafe inside one tool's description does not satisfy the requirement. It is a pass/fail criterion.